**Summed project costs fall short of the total**

A sum of project rows that misses the total by more than rounding should first be checked for skipped rows, namely those with no project or no tag value. Next, see whether data was refreshed between the two Usage and Cost Analytics API requests: unequal `data_refreshed_at` timestamps show that, and both requests need resending. With equal timestamps, verify that all pages were read. Should that hold too, send both again, because results can shift between pages. These reports are in beta (header `analytics-usage-cost-2026-08-24`).